Time from finding to a fix running in production, people-minutes per fix, and findings closed with proof are three numbers that Anthropic gives security practitioners and leaders to track. They come together with a set of 30-day next steps. Attendees receive both as takeaways from the free 90-minute virtual workshop "Cyber at the Frontier, Level 1: Defend at the Speed of AI."